A freight-routing company runs self-hosted Claude Managed Agents on Kubernetes with two environments, one for planning and one for testing. After restoring a database backup, its engineer has the old server running and the records corrected, but the sandboxes for the agents haven't been started.

The next move is to start any workers that were stopped and then deploy the sandbox chart. Run it from the top directory of the old release's archive:

```bash
helm upgrade cma kubernetes/chart --namespace cma -f cma-values.yaml --wait
```

Deploying this chart restarts the dispatcher. One run covers one environment, so the engineer runs it twice, each time substituting that environment's Helm release name, namespace, and sandbox values file.

This step permanently deletes the `/workspace` files of sessions created since the backup, even with idle cleanup off, so copy anything worth keeping beforehand.